At month's end, Priya, a freelance bookkeeper, received a client's wallet address and a request to list everything that had come in and gone out, including tokens and collectibles as well as the main coin.

The Etherscan connector for Claude handles this kind of lookup for any address. Through it, Claude can look up native coin balances, meaning holdings of a chain's own currency, and the transfer history of ERC-20, ERC-721 and ERC-1155 tokens, which are token standards. It can also retrieve normal, internal and token-transfer transaction history. The wallet-related tools include:

```
get_native_balance
get_token_transfers
get_transactions
get_internal_transactions
```

Priya can give Claude the address and ask for the balance and each kind of history. Since the connector is read-only, it retrieves these records without changing anything in the client's wallet.